To tell an Anthropic SDK how to federate from GitHub Actions to the Claude API, put each Workload Identity Federation value in the job's environment. The rule's `fdrl_...` ID goes in `ANTHROPIC_FEDERATION_RULE_ID`, and the organization's UUID goes in `ANTHROPIC_ORGANIZATION_ID`. The `svac_...` ID belongs in `ANTHROPIC_SERVICE_ACCOUNT_ID`. A path such as `/tmp/gha-jwt`, where the job writes GitHub's OIDC token, is the value of `ANTHROPIC_IDENTITY_TOKEN_FILE`. When one federation rule spans multiple workspaces, the job must also supply the `wrkspc_...` ID as `ANTHROPIC_WORKSPACE_ID`.